Porting a grant-report generator to Microsoft Foundry, a developer at a wildlife charity goes through its calls one at a time. Most create Word documents using a packaged style guide. One small script fetches the stored package so that she can diff it against her local copy.

The style guide is an Agent Skill, and Foundry lists Agent Skills as available through the Messages API on all models. Two limits apply. First, only Hosted on Anthropic deployments are covered, so she confirms her deployment type. Second, Foundry does not support the skill version download endpoint:

```
GET /v1/skills/{skill_id}/versions/{version}/content
```

Report generation carries over with the usual Messages API setup, which is the Skill's `type` and `skill_id` in `container.skills` plus the code execution tool. The diff script depends on the unsupported endpoint, so she drops it from the Foundry build and keeps her Skill files in version control.